`resume_session_at` and `resume_drops_turn` are two `ClaudeAgentOptions` settings for truncating resume, added in version 0.2.137 of the Claude Agent SDK for Python. The first, `resume_session_at`, forks a session at an earlier transcript entry. The second, `resume_drops_turn`, validates that only entries from a specific turn are discarded. Together they enable a safe rewind to before the last prompt without silently dropping messages the application has not observed.